Claude Ship, Anthropic's product for reviewing, fixing, and approving pull requests, was built in response to a change in how code gets written. Anthropic said in its November 23, 2026 announcement that a lot of developers now build with agents, and that Claude writes most of the Claude Code team's code. That team wanted everything after the pull request to move as fast. Anthropic stated the goal as: "ship code as fast as teams write it."